A developer on a warehouse-inventory chatbot drafted this note after her Azure subscription failed to connect: "Linking is broken for us, some error about usage, please fix." It doesn't say which company, which subscription, or which error.

When you ask your Anthropic account team or Anthropic support about a linked cloud account in the Claude Platform Verification Portal, include three details:

1. Your organization's name.
2. The account's ID, here that of her Azure subscription.
3. The exact message that you got.

The precise wording matters because the portal has similar-sounding messages with different fixes. For an Azure subscription that verifies but doesn't link, “No Claude usage found in Microsoft Foundry for this subscription” and “Claude usage in this subscription is already linked somewhere else” both mention usage. Her rewritten note should copy the message word for word beside the name and ID.